**Three beginner questions, one place to look**

Owen manages bookings for a wedding band. He has a folder of set lists and venue notes, and when he sits down to use Claude, he stalls. He isn't sure what Claude is able to do, he doesn't know what to type, and he can't tell how his own material would come into the picture.

Getting started with Claude, on Claude Academy, covers those three points. It explains what Claude can do, how to write a first prompt (the message or instruction a person gives Claude), and how to set up a task with your own files and tools. The last topic is the one that relates to Owen's folder.

To find it, Owen opens the "Claude for personal use" collection at https://academy.claude.com/collections/claude-for-you and looks in the "Start here" group.